**Listing review cases and notices: one permission or two?**

*Building a small internal dashboard on Claude Platform on AWS that shows open review cases and any notices. One IAM action?*

You need two. Both belong to the Safety Cases API, which your team uses to review messages that automated safety monitoring flagged.

`RevealAccountComplianceReviewCases` covers the list and the single-case read:

```text
GET /v1/compliance/review/cases
GET /v1/compliance/review/cases/{id}
```

`RevealAccountComplianceReviewNotices` covers the notices route:

```text
GET /v1/compliance/review/notices
```

Grant both with `Resource: "*"`, since they are account-scoped and can't be narrowed to a workspace or region. Neither action authorizes reading the prompts and responses of the flagged messages. The dashboard's role should still be one that you trust with all of your organization's Safety Cases.